An organization can modernize its code without giving up the release of its next great feature, according to Anthropic. The claim is addressed to IT and engineering organizations weighing whether to upgrade legacy systems, migrate a codebase to Python or Java, or split a monolith into microservices. Anthropic makes this argument in its guide on claude.com, The Code Modernization Playbook, which offers it as "the good news."